A prompt that ends in `…[truncated]` in your OpenTelemetry collector was shortened by the Claude for M365 add-in, which limits each prompt, reply, tool-input, and tool-output attribute to 4,000 characters by default. Longer values are possible but carry a risk: many backends truncate or drop oversized attributes at ingest, and a span that gets dropped is lost from the audit trail completely. Check first what the collector and the tracing backend accept. Then set a positive integer, which the add-in clamps to between 256 and 32,000, in `otlp_attr_max_chars`.